Deciding how to respond to a flagged agent is easier with the details in front of you: what was found, the evidence for it, and a recommended fix. Self-hosted Claude Managed Agents shows these details when you pick a risk from the check results and then pick a session. The starting point is the **Risk detection** page in the console on your server.